**Q: One Linux server, Docker installed. Can it host a Claude Enterprise MCP tunnel?**

Yes. Docker Compose is the setup path for running MCP tunnels on a Linux host, alongside Helm for Kubernetes. The Docker Compose setup covers the deployment and has you test a tool call.

Docker doesn't check Anthropic's signatures on the `tunnel-gateway` (proxy) and `tunnel-client` images, so verify them before each install or upgrade. When you upgrade later, run the Docker Compose commands in the install's deployment directory unless a step says otherwise. Don't reuse the research preview's Docker Compose file for an in-place upgrade: a tunnel with the banner "This is a beta tunnel" must be replaced.